A finance director asks Tomás, the company's product counsel, whether software may start picking out odd expense claims. Tomás also wants a general check of last month's approvals, and he wonders whether those are two different commands.

They are one command with two modes. The policy-monitor skill, part of the ai-governance-legal plugin in Anthropic's claude-for-legal repository, chooses its mode from the argument:

```
/ai-governance-legal:policy-monitor
/ai-governance-legal:policy-monitor "We want to use AI to automatically flag expense reports for review"
```

The first line runs sweep mode, which compares saved outputs since the last sweep with the current AI policy. Sweep mode also applies when the argument is `--sweep` or when a schedule triggers the run. The second line passes a description of a proposed AI practice, so it runs direct query mode and compares that one practice with the policy and the use case registry.